`uv run server.py` starts a Model Context Protocol (MCP) server in a terminal, and a server using the stdio transport then listens on `stdin` (standard input) and writes its responses to `stdout` (standard output).

```
uv run server.py
```

With the server running, you can paste JSON messages straight into that terminal and see its responses immediately. No separate client has to be written for this kind of test.